**Q: I've written an agent for my Claude Code plugin. My understanding is that a slash command can start it just by naming it in the prompt text. Correct?**

Correct, provided the agent is defined in the plugin's `agents/` directory. According to the command-development reference in Anthropic's plugin-dev plugin, commands trigger plugin agents through the Task tool: the command names the agent, and Claude automatically uses the Task tool to launch it. The reference adds that the agent has access to the same plugin resources. Its example names a `code-analyzer` agent and passes a file path as the first argument:

```markdown
---
description: Deep analysis using plugin agent
argument-hint: [file-path]
---

Initiate deep code analysis of @$1 using the code-analyzer agent.

The agent will:
1. Analyze code structure
2. Identify patterns
3. Suggest improvements
4. Generate detailed report

Note: This uses the Task tool to launch the plugin's code-analyzer agent.
```